**Code review: tool lists for two subagents (TypeScript Claude Agent SDK)**

The change under review adds two subagents, which are separate agent instances that the main agent can delegate to.

```typescript
import { query } from "@anthropic-ai/claude-agent-sdk";

const run = query({
  prompt: "Review the authentication module for security issues",
  options: {
    agents: {
      "code-reviewer": {
        description: "Expert code review specialist. Use for quality, security, and maintainability reviews.",
        prompt: "You are a code review specialist.",
        tools: ["Bash", "Read", "Grep", "Glob"],
        model: "sonnet"
      },
      "test-runner": {
        description: "Runs and analyzes test suites. Use for test execution and coverage analysis.",
        prompt: "You are a test execution specialist.",
        tools: ["Read", "Grep"]
      }
    }
  }
});
```

**Structure: approved.** In TypeScript, `query` comes from `@anthropic-ai/claude-agent-sdk`, and subagents are plain objects keyed by name under `options.agents`.

**`code-reviewer` tools: change requested.** This subagent is meant to be read-only, so remove Bash and use `["Read", "Grep", "Glob"]`. Limiting a subagent to specific tools lowers the risk of unintended actions. The same reasoning applies to a `doc-reviewer` subagent: given only Read and Grep, it can analyze documentation files and can never modify them by accident.

**`test-runner` tools: change requested.** It has to execute test commands, and the current list gives it no means to do so. Grant Bash access with `["Bash", "Read", "Grep"]`.

**Other fields: approved.** Each `description` tells Claude when that subagent should be used, and each `prompt` establishes behavior and expertise. Setting `model: "sonnet"` overrides the default model for the reviewer. The `tools` field is the one that limits what a subagent can do, which is why both requested changes are there.